**Case notes: two after-hours incidents at Zingage customers**

Home care agencies once covered nights with people. According to Anthropic's case study on Zingage, an AI agent platform built on Claude, a caregiver calling out sick for a night shift meant that a manager got up, searched the electronic medical record (EMR) manually, phoned caregivers one at a time, and recorded the whole process for Medicaid compliance. Zingage CEO Victor Hunt recalled "managers sleeping next to their phones, running five-person on-call rotations costing $300K or more per year just to fill last-minute call-outs."

**Note 1: a staffing gap.** A caregiver at a private pay agency phoned at 1:45 AM to cancel her morning shift. After Zingage's voice agent confirmed the affected shift, the system checked the EMR for the patient's care requirements, sent texts to 23 caregivers, and made AI-powered calls to qualified replacements. The replacement was confirmed and assigned, with shift notes posted, by 3:36 AM.

**Note 2: a fall.** On a Saturday evening an elderly patient fell at home, was cleared by emergency medical services, and refused hospital transport. Zingage's escalation to the on-call administrator went unanswered, so it decided the circumstances warranted notifying her son. A wellness check, family updates, and step-by-step documentation followed. No human administrator took part in the fifty-six minutes.

**What the team changed.** Hunt said that strong underlying reasoning quickly makes the instructions given to a model the weakest link. Zingage responded by documenting its workflows and edge cases much more rigorously, and Hunt said this made the whole system better.